Individual is the account type that the Claude changelog gives for the ability to take one's own chats and put them into one's private projects. Anthropic files this capability under Projects, a feature of the Claude product. The changelog entry with that combination of account type, feature and product is the beta from Dec 14, 2026 called "Move chats into projects."